Claude writes the chunk descriptions in the Claude Cookbook's contextual retrieval pipeline (guide dated September 13, 2024), while the embedding vectors come from Voyage AI. Texts go out 128 at a time through a `voyageai.Client`, and each call returns one batch of vectors:

```python
self.voyage_client = voyageai.Client(api_key=voyage_api_key)
self.voyage_client.embed(texts[i : i + batch_size], model="voyage-2").embeddings
```

Because the calls produce a list of batches, a final comprehension merges them into one flat list of embeddings. The Python code doing this is the `_embed_and_store` method of the `ContextualVectorDB` class, with `batch_size` set to 128.